The support manager at a furniture retailer wants seasonal staff placed automatically into the group that takes turns answering customer calls. Her developer's Zoom app so far requests `phone:write`, and he cannot find any queue API in that scope's list.

In the classic OAuth scopes reference of the Zoom plugin (anthropics/knowledge-work-plugins), call-handling group APIs are associated with `phone:write:admin` and are not listed under `phone:write`. The admin list includes "Create a call queue", "Add members to a call queue" and "Assign numbers to a call queue". It also covers creating, updating and deleting shared line groups, managing monitoring groups, adding and removing call pickup group members, "Add a call handling setting", "Update a call handling setting" and "Update an auto receptionist policy". The developer needs `phone:write:admin`, described as "View and manage all users' phone information".